# Design note: an automated job that syncs service account metadata

**Context.** We keep descriptions of our Claude API service accounts in a repository and want a scheduled job to push them through the beta Update Service Account endpoint. A service account is a named non-human identity within our organization.

**Scope.** The job edits account metadata only. A service account is a pure identity, just a name and an organization, while authorization lives on whatever references it, such as federation rules. Changes to those rules are outside this job.

**Credential.** The endpoint demands an OAuth access token with the `org:admin` scope and rejects Admin API keys. Of the two ways to obtain the token, the unattended job uses a workload identity federation rule. Engineers who run the sync by hand use `ant auth login --scope org:admin`.

**Role handling.** The job never sends `organization_role`. Our first draft echoed each account's current role back in every request, but setting the value to `admin` may require an interactive credential, namely a user OAuth token or a Console session, even when the role is unchanged. Omitting the field leaves the role as it is. Promotions to `admin` are done by a person who holds an interactive credential. Each request body is therefore only this:

```json
{"description": "Publishes nightly builds"}
```

**Error handling.** On failure, the job logs the HTTP status together with `error.details.error_code` from the response body. It recognizes `sandbox_egress_restricted`, which arrives with status 403, and reports it by name. A default branch covers the general HTTP errors that any Claude API method can return.